**Estimating what one particular PDF will cost with Claude**

*The per-page ranges are pretty wide. How do I get a number for my own file?*

Use the token counting feature of the Claude API, which can estimate costs for your specific PDFs. The general figures are only a guide: text typically takes 1,500–3,000 tokens per page depending on how dense the content is, and each page's image takes at most 1,568 visual tokens. Because the total depends on the text extracted from your document and on its number of pages, counting tokens for the actual file gives an estimate tied to that file. Standard API pricing applies, with no additional PDF fees to add.